An inside sales rep runs a call blitz and an email enrollment on the same morning. Some contacts fail because they have no phone number, and others fail because the outreach tool's limit was hit. The contact-actions skill in the Common Room plugin gives Claude a separate fix for each.

For "Missing email or phone", the choices are to skip that contact or to find the detail and save it first. For "Provider quota reached", where the provider is a connected tool such as Outreach or Salesloft, the fix is to wait for the quota to reset and then rerun the failed contacts. That rerun is never automatic under the skill: Claude offers it once the cause is fixed, and it goes ahead only if the rep agrees.